A senior associate at a large firm is working on one client's feature review. He has two questions: will Claude look into other clients' files while managing this one, and will it change his files without telling him?

The `matter-workspace` skill, in the product-legal plugin of Anthropic's `anthropics/claude-for-legal` repository, sets a rule for each. First, the skill instructs Claude never to read across matters unless `Cross-matter context` is set to `on` in the practice-level CLAUDE.md. That file is the practice profile at `~/.claude/plugins/config/claude-for-legal/product-legal/CLAUDE.md`. The rule serves the skill's purpose, which is to keep context from one engagement from leaking into another.

Second, the skill instructs Claude to show the user what changed and to confirm before writing. If the associate wants cross-matter reading, `Cross-matter context` has to be `on`; otherwise the skill keeps each matter apart.